**`--mcp-config` with multiple files in Claude Code**

`--mcp-config` is a Claude Code flag that gained support for multiple MCP config files in version 1.0.73. The files are listed one after another following the flag. That release made a second MCP change as well: pressing Esc cancels an OAuth authentication flow.

```
--mcp-config file1.json file2.json
```